"Introduction to agent skills", a Claude Academy course on teaching Claude Code your standards through skills, is made up of 6 lessons and takes about 1 hour to complete. The course does not award a completion badge. Skills, its subject, are pieces of written guidance that Claude Code reads automatically when a request matches them.